**If I self-host the sandbox, does the agent's memory live on my machines or Anthropic's?**

The store lives with Anthropic and a working copy lives with you. In Claude Managed Agents self-hosted sandboxes, Anthropic keeps hosting memory stores, version history included. The Python, TypeScript or Go `EnvironmentWorker` downloads each attached store to `/mnt/memory/<store-name>/` and syncs it on an interval.

For the duration of the session, that copy under `/mnt/memory/` is your responsibility. If several sessions share a filesystem, you set the permissions and isolation between them.

The `ant` CLI worker doesn't mount memory stores. They are also unavailable for self-hosted environments on Claude Platform on AWS and on Claude Models on Google Cloud (Anthropic managed).